**Tried to delete a Bundle Domain in Claude Tag, got a 400 with `domain_read_only`. Meaning?**

The Bundle Domain that you tried to delete is read-only. In the beta Claude API, the Delete Bundle Domain method (`DELETE /v1/organizations/claude_tag/bundles/{bundle_id}/domains/{domain_id}`) answers with HTTP status 400 and the error code `domain_read_only` in that situation. The code arrives as the value of `error.details.error_code` in the response body. Status 400 is not unique to this case, since the same method also uses it for `bundle_attachment_not_supported` and `bundle_on_call`, so match on the code when your program needs to detect a read-only Bundle Domain.